Escalation questions only branch correctly if the interviewer already knows what kind of practice the user works in. For that reason, the practice-setting question in Anthropic's corporate-legal plugin comes once and near the start, ahead of the company profile (Part 1) and the practice-area modules. The reply is stored in the plugin config as a `**Practice setting:**` line inside `## Company profile`. This instruction belongs to the `/cold-start-interview` skill in the anthropics/claude-for-legal repository on GitHub.